**Q: A colleague told me I need to serve as a community moderator before I can become an MCP Maintainer, and that I'd have to drop the moderator job afterward. True?**

Both claims are wrong. SEP-2148 (MCP Contributor Ladder, created 2026-01-15) makes Community Moderator a parallel track in the Model Context Protocol project. It is not a prerequisite for technical advancement, so you can reach Maintainer without ever moderating.

You also would not have to give it up. Moderators may hold other roles, such as Member or Maintainer, at the same time. In fact, Member status is the minimum needed to become a moderator.

Moderating can still help your case. Moderator experience is valued for advancement to any role, particularly where community judgment is important.